Kenji runs infrastructure for a game studio. He needs to add a new entry to his Claude organization's federated identity setup, and he wants to see what is already there so that he does not add a duplicate.

Both steps use one path among the Federation endpoints of the Claude API's beta organization reference. The entry he is adding is a federation issuer, and the HTTP method decides the action:

```
GET  /v1/organizations/federation_issuers
POST /v1/organizations/federation_issuers
```

**GET** is List Federation Issuers, and **POST** is Create Federation Issuer. Kenji lists first, checks the result, and then creates. Each call requires an OAuth access token with the `org:admin` scope, which he can get from `ant auth login --scope org:admin` or from a workload identity federation rule. An Admin API key is not accepted for either one.